Felix wrote a Claude Code plugin with a helper script and hard-coded the script's absolute path, copied from his own disk. After an update to the plugin, that path still names the previous version's folder.

Claude Code stores each installed version of a marketplace plugin in its own directory under the plugins root, which is `~/.claude/plugins` unless `CLAUDE_CODE_PLUGIN_CACHE_DIR` is set:

```
cache/<marketplace>/<plugin>/<version>/
```

Here `<plugin>` is the marketplace entry name and `<version>` is the resolved version. Felix should refer to the directory through `${CLAUDE_PLUGIN_ROOT}`, which points at it. The path behind that variable changes with every version, so files meant to survive updates belong in `${CLAUDE_PLUGIN_DATA}`, the plugin's persistent directory. Some plugins load in place instead of from a cached copy, such as relative-path plugins in a marketplace added from a local path, where `CLAUDE_PLUGIN_ROOT` points at the source directory.